**Shortest recipe for always-on subagent fan-out with the Claude API?**

There are three parts, and none of them is a dedicated parameter, because the API has no orchestration setting. Anthropic's orchestration mode example assembles the behavior from documented pieces:

1. Run each request at a documented effort level, such as `xhigh`.
2. Send a mid-conversation system message saying the mode is active, followed by an occasional one-line refresher and an exit notice at switch-off. This requires a model and platform that support such messages.
3. Write standing consent into your orchestration tool's description, so that it says to author and run a workflow for every substantive task, without asking first, while the mode is on.

Fan-out multiplies token usage, so reserve the mode for work worth the cost.